A task that exists only as a description in the teacher plan counts as a failure in Anthropic's `k12-lesson-differentiation` skill (k12-teacher-skills repository). Whatever the plan has students doing, whether tier problems, an exit ticket or work for early finishers, must be printed for students on one or more of the three tier documents. The anchor activity has a stricter rule and appears on all three via `from_shared: anchor_activity`. Until this and all other cross-check items pass, Claude is instructed not to make any document. The test is the plan-to-tier half of check O6, named artifact alignment.